`HTMLCanvasElement` is the type that the Zoom Video SDK for Web's TypeScript definitions expect for screen sharing, even in cases where the app uses a video element. The workaround is a cast that goes through `unknown`, so an `HTMLVideoElement` can be handed to a method such as `startShareView`.

```typescript
const video = document.getElementById('share-video') as HTMLVideoElement;
await stream.startShareView(video as unknown as HTMLCanvasElement, userId);
```